Jackson's job in the Anthropic Java SDK is JSON serialization and deserialization. The SDK has both a default Jackson version and a minimum one, and they differ. It depends on 2.19.4 by default, so that is the version a project gets unless its Maven or Gradle config overrides it. Compatibility reaches further back: the SDK is compatible with Jackson 2.13.4 or higher. If it detects an incompatible version at runtime, it throws an exception.